A builder's `build()` method in the Anthropic Java SDK normally throws an `IllegalStateException` when a required body parameter or property of a Claude API request is still unset. Passing `JsonMissing.of()`, from the class `com.anthropic.core.JsonMissing`, to that parameter's builder method omits it on purpose. Only some required parameters can be omitted like this; on a Messages request, for instance, `create()` and `createStreaming()` throw an exception if `model` or `maxTokens` is omitted.

```java
import com.anthropic.core.JsonMissing;

MessageCreateParams params = MessageCreateParams.builder()
    .maxTokens(1024L)
    .model(Model.CLAUDE_OPUS_5_6)
    .messages(JsonMissing.of()) // omitted deliberately
    .build();
```